**Q: Which companies appear in Anthropic's enterprise agents guide?**

L'Oreal, Lyft, and Rakuten. Anthropic's guide, introduced in the April 30, 2026 article "Building AI agents for the enterprise," includes customer stories from all three. They serve as examples of organizations that, in Anthropic's description at the time, were already doing the work of enterprise AI transformation. The guide itself is built on three pillars of that transformation, and Anthropic says it assembled the material to help leaders chart their path.